A developer on a small product team wants the AI agent in her editor to work with Zoom through tools. Before planning anything, she needs to know how the connection is carried and whether her client can use it.

The partner-built Zoom plugin for Claude answers this in its `zoom-general` skill. The Zoom MCP remote server works over Streamable HTTP/SSE. The skill says to take this path when the target client or agent supports MCP transports, and gives Claude and VS Code as examples of such clients. So her first check is on the client side: does the agent she plans to use support MCP transports? If it does, the request can go through the plugin's `zoom-mcp` skill, which covers AI-driven tool workflows over Zoom data.